`event.delta.type` and `event.content_block.type` are separate fields on separate events in a Claude API stream read through the Anthropic Python SDK. The block kind, such as `"thinking"` or `"text"`, is read from `event.content_block.type` on a `content_block_start` event. The kind of incremental content is read from `event.delta.type` on a `content_block_delta` event. Each delta kind keeps its payload in its own field:

```python
if event.type == "content_block_delta":
    if event.delta.type == "text_delta":
        print(event.delta.text, end="", flush=True)
    elif event.delta.type == "thinking_delta":
        print(event.delta.thinking, end="", flush=True)
```